**Worked example: from a tutoring nonprofit's request to role and onboarding documents**

*The request.* In Claude Academy's use case on creating a volunteer management system, a literacy nonprofit writes to Claude: "We currently have 45 volunteers but our systems are fragmented—role descriptions are outdated, onboarding is inconsistent, and we track volunteers in scattered spreadsheets." After that description of the problem, the prompt lists four things to build: role descriptions, an onboarding system, communication templates and a tracking system.

*The response.* Claude's output in the example mirrors that list. It returns a role descriptions document, a complete onboarding guide, a library of communication templates and an Excel volunteer tracking system. The first two address the outdated roles and the uneven onboarding directly.

*The role descriptions.* All four positions named in the prompt are covered:

- Reading Tutors, who work one-on-one with students weekly
- Reading Buddies, who lead small group reading circles
- Event Coordinators, who organize book fairs and literacy events
- Administrative Volunteers, who handle data entry, scheduling and communications support

Every position gets the same six parts: purpose, key responsibilities, time commitment, qualifications, training requirements and benefits.

*The onboarding guide.* This document spans the period from a person's initial inquiry through their first assignment. It contains welcome materials, a 4-week timeline with activities laid out phase by phase, background check procedures and training modules. It also includes a 15-page volunteer handbook that covers policies, procedures, safety protocols and program information.